**Claude Tag model switches in direct messages**

A model switch request in Claude Tag, which is available on Team and Enterprise plans, works in Slack direct messages as well as in channel threads. The user asks Claude in plain language for the model they want. In a one-to-one direct message, the new model applies to that conversation only. In a group DM, it applies to the thread in which the request was made.